When a Claude Managed Agents (beta) session goes idle because the next move belongs to your application, your TypeScript code must stay on the stream. The `session.status_idle` event tells this case apart through its stop reason. Label the iteration as `loop: for await (const event of stream)`, then write this check in the idle case:

```typescript
if (event.stop_reason.type !== "requires_action") break loop;
```

Any other stop reason exits the labeled loop. The one value that keeps it running, because the session is waiting on the client, is `requires_action`.